**When a Claude Science plugin needs a public website**

Some Claude Science plugins get their information from public websites. If you are on Pro, Max, or Ultra, Claude can usually reach those sites only with two settings on, so open **Settings > Capabilities** and check them. One is **Allow plugin-listed web requests**. The other is **Use the internet while making files**, which is labeled **Allow network egress** in some accounts. Members on Team or Enterprise plans depend on an Owner, who controls both.